Tomás is writing a small setup script that registers his company's trace collector with the Claude API. He has an Anthropic API key in an environment variable but is unsure where the key belongs in the request.

For the Create a Telemetry Destination call, which registers an OpenTelemetry endpoint for the organization, the reference request passes the key as a Bearer token in the `Authorization` header. It sends three headers in total:

```bash
-H 'Content-Type: application/json' \
-H 'anthropic-version: 2026-10-21' \
-H "Authorization: Bearer $ANTHROPIC_API_KEY"
```

`Content-Type` marks the body as JSON, and `anthropic-version` is listed as an optional header for this endpoint. These headers go with `POST https://api.anthropic.com/v1/organizations/telemetry_destinations`. Claude Platform on AWS and Google Cloud (Anthropic managed) authenticate this call with cloud credentials instead of the Anthropic key.